One genealogy startup runs two agents: the first researches family surnames, and the second maintains the site's code. The developer wonders whether both need instructions about when to get help from a smarter model.

Both use the advisor tool (beta, header `advisor-tool-2026-03-01`), which lets an executor model consult a higher-intelligence advisor model mid-generation. It comes with a built-in description that nudges the executor to call it near the start of complex tasks and whenever it runs into difficulty.

For the surname researcher, that is typically enough, because research tasks usually need no extra prompting. The coding agent is different. In some domains, and coding in particular, an executor without system-prompt steering tends to call the advisor too rarely. That agent should get Anthropic's suggested system prompt for coding tasks, which spells out when to make the call.